**`inference_geo`: the same pin everywhere, or no pin**

`inference_geo` pins an agent's inference geography and is set in the `model` of its definition in Claude Managed Agents (beta). For an agent with the `multiagent_20261001` type, which Amazon Bedrock doesn't offer, the value must agree across the lead and every agent in `subagents.predefined_agents` and `workflows.predefined_agents`. The only alternative is that none of them sets it. A mismatch in either list draws a 400 validation error, checked when the agent is saved and when a session-create override changes a pin.